Midway through fixing a bug in a Claude Code cloud session, Ingrid decides she would rather finish at her desk, in her own terminal. She maintains a small open-source mapping library and can never remember the command for carrying the work over to her laptop.

Since Claude Code 2.1.223, cloud sessions include a `/teleport` hint that shows how to continue locally. The command it points to is:

```
claude --teleport <session id>
```

Ingrid replaces `<session id>` with the ID of her cloud session and runs the line on her own machine to continue the session there. What 2.1.223 added is the hint itself, so the instruction for moving to a local session is now shown inside the cloud session.